A ticketing platform's on-call engineer is paged for each `500` or `503` from the nightly job that adjusts Claude's Slack settings, and she reruns it by hand.

Most of those reruns can be automated. In the Claude Tag API (beta, Claude Enterprise organizations only), a `500` is an internal error, a `503` is usually temporary, and both get the same treatment: resend the request unchanged, with exponential backoff, up to a limited number of attempts.

Two kinds of request stay out of that plain resend: one that creates a Claude Tag Bundle, and one for a Bundle's repositories or plugins. For repositories or plugins, the job reads the list again to see what was stored, then retries with backoff only if the change is still needed. When every attempt fails, the job stops retrying, and that is the moment to page a person.